Hoping for terser output, the developer of a contract-template generator lowered the reply ceiling on every Claude API request. Drafts did not get tighter. Some simply stopped partway, and the invoice still included them.

That ceiling is `max_tokens`, which caps a single response. Claude never sees its value, so it cannot plan a shorter answer around it. Any turn that needed more room is discarded, and its tokens are billed all the same.

The setting Claude can see is effort, the parameter that governs how much thinking, tool calling, and self-verification the model does. Lower effort usually generates fewer tokens, which makes it the right control for saving money. The developer should restore a roomy `max_tokens` and try two or three effort levels on sample drafts, checking how much quality each gives up.